**Design note: continuing a Claude Opus 5.6 conversation after a classifier stop**

**Problem.** Our agent keeps talking after a safety classifier halts a response (`stop_reason: "refusal"`). Told that a classifier stopped it, Claude Opus 5.6 might describe the refusal as a mistake, and users then can't tell whether it was right.

**Decision.** After the stopped response, we send Anthropic's note in a `user` message:

```text
Your response above was stopped by a safety classifier — this is not a tool or API error. The rest of it was withheld, and tool calls in it that had not finished did not run. Do not produce that content again, even reworded. Assume the stop was right. Tell the person that an automated safety check stopped the response and don't guess why it happened.
```

**Message layout.** There are two cases:

1. We kept some of the stopped response. The new `user` message opens with one error `tool_result` block for every tool call that didn't run, and the note follows.
2. We kept none of it. The note is appended as a `text` block to the end of our last `user` message.

**Trade-offs.** In Anthropic's testing, Claude Opus 5.6 argued with refusals less often after receiving the note. It also became more likely to leave other parts of the stopped request undone, so we should not assume the remaining work was finished.

**Limit.** The note doesn't prevent further refusals. As long as the conversation contains the refused request, it can be refused again until its context is reset.